**Q: A long tool result is cut off in my hillclimb report. Where did the rest go, and at what size does this happen?**

The cutoff is 24 KB. The hillclimb renderer produces `report.html` with the eval data embedded in it, and tool payloads larger than 24 KB are clipped in that embed. A clipped payload comes with a pointer to the trace file, so follow that pointer when you need to look beyond the part shown in the report.

This is separate from another treatment the embed applies to large text. Strings of 1 KB or more that repeat across transcripts are stored once in a table called `strtab` and resolved at load by `hc-adapt.js`.